The choice of Anthropic npm package in a TypeScript or JavaScript project depends on how the requests reach Claude. A team that calls Claude at api.anthropic.com, the direct Claude API, should use `@anthropic-ai/sdk`. A team that reaches the Claude API through Google Vertex AI should use the Anthropic SDK for Google Vertex, which is published on npm as `@anthropic-ai/vertex-sdk`.